Two conditions decide whether an organization can ask its members in-product questions about their Claude usage. The organization has to be on an Enterprise plan, where the capability is offered in beta, and it must not be using customer-managed encryption keys (CMEK). The feature these conditions govern is Claude surveys. Anthropic says CMEK protections are coming soon, but a CMEK customer is excluded for as long as the beta lasts.